**What a repository grant does in Claude Tag**

A repository grant in Claude Tag makes a GitHub repository available for Claude to clone when working in a Slack channel. The grant doesn't load the code. A session receives the repository's code only once a request names that repository. For example, after an admin grants a repository to a channel, a member brings the code into the session by asking Claude to read a file from that repository and naming it in the message.